`POST` requests that Claude's sandbox environment in Claude Tag used to permit can start being refused, or client certificates can break, after a rule meant to allow the host is added. The cause is an allow entry for a host that the environment already allowed. A method or port keeps working if it is listed in that domain entry's match fields, which include `methods` and `ports`. The beta Claude Tag API that manages entries is restricted to Claude Enterprise organizations.